**Anthropic Terraform provider: installation and beta caveat**

The Anthropic Terraform provider is Anthropic's official provider for managing Claude Platform resources as code. It is installed from the Terraform Registry with this setting:

```
source = "anthropics/anthropic"
```

Its source code is available in a GitHub repository. Anthropic announced the provider in beta on Dec 3, 2026, with the warning that resource types and arguments can change during the beta.